The `usage` object in a Claude Messages API response reports the tokens that the request used. It is the place to look for requests involving server tools, such as web search or code execution, or MCP servers. Such requests cannot be measured in advance with the token counting endpoint, `messages/count_tokens`, which answers them with an `invalid_request_error`. The advisor tool is the one server tool exempt from that rejection.